**How a prefix edit gets caught: following one conversation through the audit**

Picture a three-turn chat in a Java application on the Claude Messages API. Between the second and third requests, the application removes one entry from `tools`. Preserved thinking treats the `system` prompt, the `tools`, and the earlier messages as a prefix that must not change, so a `thinking` block written before the removal is no longer valid. Here is how `/claude-api preserved-thinking-migration`, a subcommand of the `claude-api` skill, exposes that edit.

**Before the chat is examined.** The Scope step asks whether this integration is affected. Three test requests follow, sent to verify that a deliberate edit is reported by the API.

**The chat is captured.** In Find, the skill records a few multi-turn sessions from the application itself. It diffs consecutive requests: the first against the second, the second against the third. The second diff reveals the missing tool, and the responsible code joins a list of every place where the prefix is edited.

**The chat is replayed.** Measure sends the sessions again with `"drop_block"`. For this conversation the output would say that `thinking` blocks were lost, at which turn, and why. None of the application's tools fire, since each replay sets `tool_choice` to `none`, and each one requests only a few output tokens.

Both the three tests and the replays are real requests charged at the model's normal rates. The skill states the cost and asks you to approve it ahead of sending them. Fix and Report come after these steps.